Step 5 of the `onboarding` skill in the Claude for Manufacturing plugin is titled "Map vocabulary". In it, Claude captures the plant's own word for each join key and for each organizational unit, so that every output speaks the plant's language. The skill describes the step as short and adds that it changes every report the plant's people ever read.